`survey-results` is the part of Jotform's Survey Builder plugin for Claude that deals with the answers a survey has received. It explores survey responses, ratings, recommendation scores, themes and individual replies. The plugin as a whole is described as letting users explore permitted replies on forms they can access through a connected Jotform account.